**Q: `--agents` in Claude Code only takes inline JSON, right? My definitions are getting long for a command line.**

Not since Claude Code 2.1.281. That release improved the `--agents` flag so that it accepts the path to a JSON file as well as inline JSON. The file-path form comes with a condition: it works with `-p`. In a `-p` run you can therefore keep the definitions in a JSON file and pass the file's path to `--agents`, while inline JSON remains accepted.

Claude Code 2.1.281 also relaxed one rule on the content: `--agents` now allows an empty `prompt`.